**When a warm clone still downloads a whole branch history**

A Claude Code cloud session on a self-hosted runner can pull a branch's full history even though the operator supplied a clone ahead of time. The cause is a shallow clone whose oldest commit is newer than the point where the session's branch forked. Fetches into a clone with an `origin` remote carry no depth limit, whether or not `CLAUDE_RUNNER_FETCH_DEPTH` is set. Starting from a full clone limits every session's download to the commits it lacks. So build the clone, single-branch or not, without `--depth`. Self-hosted environments are a public beta for Team and Enterprise plans.